`source` is the innermost object of a Claude API web fetch result, and for a plain-text page its `data` field holds the page text. It sits inside a `document`, which is the `content` of a `web_fetch_result`, which in turn is the `content` of the outer `web_fetch_tool_result` block:

```json
{
  "type": "web_fetch_tool_result",
  "tool_use_id": "srvtoolu_01HxbWnMRmbWyMfUtJKC45rA",
  "content": {
    "type": "web_fetch_result",
    "url": "https://example.com/article",
    "content": {
      "type": "document",
      "source": {
        "type": "text",
        "media_type": "text/plain",
        "data": "Full text content of the article..."
      }
    }
  }
}
```